**Q: Getting `tag_key_not_list` when adding a project tag value. Why?**

The tag key has `allow_any_value` set to `true`, which means that it accepts any value. For such a key, the Claude Admin API neither lists values nor adds them, so the Add Project Tag Value endpoint answers with HTTP `400` and the error code `tag_key_not_list` in `error.details.error_code`.

If you want the key to have a list of values, an owner can switch it to a list in claude.ai's settings. The Admin API for project tags is in beta for eligible Claude Enterprise organizations, and requests need the header `anthropic-beta: ce-project-tags-2026-10-09`.